**apt, dnf and apk installs of Claude Code**

The apt, dnf and apk package managers can install Claude Code on Debian, Fedora, RHEL and Alpine. They are additional options alongside the native install, which is the recommended method, and alongside Homebrew and WinGet. To confirm that an installation worked, run `claude --version`, which prints a version number followed by `(Claude Code)`.